**Converting lab instrument output to ASM**

Output from 40+ types of laboratory instrument, including plate readers, chromatography systems, qPCR, spectrophotometers and cell counters, can be turned into Allotrope Simple Model (ASM) format. The input files may be PDF, CSV, Excel or TXT. This conversion is the job of the Instrument Data to Allotrope skill, one of five analysis skills in the Bio-Research plugin from Anthropic.